**Does the route to Claude on AWS or Google Cloud affect tracing status?**

On AWS, Claude can be reached through Amazon Bedrock, Amazon Bedrock (bedrock-runtime) or Claude Platform on AWS. Claude Models on Google Cloud comes in an Anthropic managed and a Google managed variant. Whichever of those five a team picks, the Anthropic SDK's OpenTelemetry tracing is stable there. The same holds for Microsoft Foundry and for the Claude API itself, so span emission isn't limited to direct API users.